**Telling Claude Desktop which model an alias routes to**

Suppose a self-hosted LLM gateway exposes `claude-sonnet-5` under a routing alias of its own that carries no model version. For users of Claude Desktop on third-party (3P) to get the **Effort** control of `claude-sonnet-5`, and for sessions to assume its context window, the app has to be told which Claude model is behind the alias. From version 4.29.0 onward, an administrator does this by adding the alias to `inferenceModels` and putting the Claude model's ID in that entry's `behavesAs` field.